**Listing members' personal preferences with Anthropic's Compliance API**

To list the personal preferences that belong to the members of an organization, Anthropic's Compliance API offers an endpoint that is in beta. A caller sends a GET request to a path that begins with `/v1/compliance/organizations/`, continues with the `{org_uuid}` placeholder, and ends in `/user_preferences`. Written out in full, the request line for this beta endpoint reads as follows:

```
GET /v1/compliance/organizations/{org_uuid}/user_preferences
```